When a Claude API agent asks for one tool at a time where several independent calls were expected, the message history is the likeliest culprit: tool results formatted incorrectly there are the problem seen most often. If the history is correct, the default prompting may not be sufficient. Computing the average tool calls per message shows whether multi-call turns are happening, and inspecting batches shows whether calls rely on one another. These four items (result formatting, prompt strength, measurement, and dependencies within a batch) form the checklist for parallel tool use.